**What `--transform id --raw-output` prints**

`--transform` and `--raw-output` are global flags of `ant`, the Claude API's command-line tool. The first picks part of the response with a GJSON path expression, and the second prints a string result without JSON quotes. Used as a pair, they reduce a response to one bare value that a shell variable can hold. Here the path `id` selects the ID of an agent created through the beta agents resource:

```bash
AGENT_ID=$(ant beta:agents create \
  --name "My Agent" \
  --model '{id: claude-opus-5-6}' \
  --transform id --raw-output)
```